**Timeline: a federal civil case in the legal-clinic plugin's federal bands**

The file `legal-clinic/references/plausibility-bands/CA.md` in Anthropic's claude-for-legal GitHub repository gives the legal-clinic plugin (Claude for Law School Clinics) rough plausibility ranges for California and federal deadlines. Whatever state a clinic's bands cover, the federal table is always loaded with them. Arranged in case order, its civil rows form the sequence below. The figures are plausibility windows, not computed deadlines. FRCP and FRAP are the Federal Rules of Civil Procedure and of Appellate Procedure.

1. **Complaint filed.** Rule 4 service of process is banded at 90 days after filing under FRCP 4(m). The court may extend this period.
2. **Defendant served.** The answer falls about 21 days after service, or 60 / 90 days if service is waived. FRCP 12(a) governs, and the figure should be confirmed by service method. A Rule 12 motion to dismiss under FRCP 12(b) is filed in lieu of the answer and shares its window.
3. **Before the scheduling order.** The Rule 26(f) conference takes place here, typically about 21 days before Rule 16. The row cites FRCP 26(f) and warns that local rules vary.
4. **Judgment entered.** The civil notice of appeal is due about 30 days later under FRAP 4(a)(1)(A). When the US is a party, FRAP 4(a)(1)(B) makes it 60 days.

The file states that computation-of-time rules apply to every entry. For federal courts it names FRCP 6(a), covering calendar-day counting and the weekend or holiday extension, and FRCP 6(d), the 3-day mail extension where applicable. Its California counterparts are Code of Civil Procedure § 12 (first day excluded, last included), § 12a (next court day after a weekend or holiday) and § 1010.6 / § 1013 (extensions for mail, fax and electronic service).